Two people on a warehouse robotics team need Claude for different jobs. One maintains a production service that writes incident summaries and already runs under company IAM roles. The other wants a quick laptop script to try prompts. They worry about needing two separate integrations.

Claude Platform on AWS offers two ways to authenticate, and both share one base URL and one request format. The primary method is AWS IAM with Signature Version 4 (SigV4), in which requests are signed with AWS credentials. It is the enterprise-native path and ties into existing IAM policies, roles and auditing, which suits the production service. The second method is API key authentication, meant for simpler integration paths such as local development and scripts. The laptop script can use a key generated in the AWS Console and supplied through `ANTHROPIC_AWS_API_KEY`.